**Why a provisioned person can be locked out of Claude through OneLogin**

Someone may hold a provisioned Claude seat, authenticate successfully through OneLogin, and still fail to reach the organization. The explanation is often that the seat was created with one value and the login arrived with another. OneLogin sets up SCIM provisioning and SAML single sign-on on different tabs, so nothing forces them to read the same profile field. Because Claude links logins to seats by exact string comparison of the email, the difference produces an SSO/SCIM email mismatch. Enterprise plans and Console organizations with SCIM provisioning can encounter it.